`agent_with_overrides` is an object passed as `agent` to `sessions.create` in Claude Managed Agents (beta). Overriding `model` in it replaces the model config, including `inference_geo`, for that session only, and the agent resource stays untouched. The geo must be allowed by the workspace, and a multiagent roster's members must still all agree. Python SDK (`anthropic>=0.121.0`), with existing agent and environment ids:

```python
import anthropic

client = anthropic.Anthropic()
override = client.beta.sessions.create(
    agent={
        "type": "agent_with_overrides",
        "id": agent_id,
        "model": {"id": "claude-sonnet-5-5", "inference_geo": "global"},
    },
    environment_id=env_id,
    betas=["managed-agents-2026-04-01"],
)
```